Nothing in the Google Ads account changes until the user approves: that condition is part of a search term workflow that Anthropic's Austin Lau runs weekly in Claude Cowork. Before that approval step, the workflow mines the account and flags negatives (terms to be excluded from ad matching) along with its reasoning. This is the Google Ads search term audit, one of three demos in the on-demand Anthropic webinar "How Anthropic's marketing team uses Claude Cowork".